Kenji wrote a PHP job that manages keys and workspaces for his organization and pulls a large spending report every quarter. When a call fails, the job logs one generic line, and he has to guess which step went wrong and why.

More specific error codes help here, and Anthropic PHP SDK version 1.15.0 (2026-11-30) added three kinds. The Admin API gained the `api_key_requester_unconfirmed` error code, workspace updates gained the `user_profile_cleared` error code, and error codes were added for cost report size limits.

After upgrading to 1.15.0 or later, Kenji can catch `APIStatusException` and log what `getErrorCode()`, `getAPIMessage()` and `getDetails()` return. Those methods were added in version 1.5.0 (2026-11-04). His log then shows whether the quarterly report ran into a size limit or a workspace update failed with `user_profile_cleared`.